**Question:** What if someone copies a document's contents into the message box, or dictates it, instead of attaching it?

**Answer:** No file check runs. File checks (beta, Claude Enterprise) screen covered uploads on claude.ai, but pasted text, voice text, and plain text or code files that the app sends as text with the message all bypass them. A prompt check is the only Inference hooks check that can see such text, so keep **Check prompts and tool calls** on. That protection has two limits. The text can be stored before your AI security server answers, and when the text is long, the prompt check might see only part of it, or nothing.